**If I leave permissions unset on my Bedrock agent's tools, do calls run freely or get blocked?**

Either can happen. A permission policy decides whether a tool call needs your approval. In Claude Managed Agents on Amazon Bedrock (beta), a toolset whose `default_config` has no policy receives a default one.

For the agent toolset (the built-in tools) and for MCP toolsets, the default is `auto`. Under `auto`, a given call may run without your approval, may wait for it, or may be denied. Where `auto` isn't available, those same toolsets fall back to `always_ask`, and every call waits until you approve it. Your client has to handle waiting calls in both cases.